Code execution, memory, programmatic tool calling, tool search and tool use examples became generally available on the Claude Platform on February 17, 2026. Anthropic graduated the five tools to general availability in the same announcement that introduced web search and web fetch with dynamic filtering. Its stated purpose was to help agents perform better across token-intensive tasks.